**Q: Choosing between Claude Sonnet 4.6, Claude Opus 4.6 and Claude Opus 4.7 for a click-heavy desktop automation. Any real difference in aim?**

There is. All three use the `computer_20251124` version of the computer use tool, which needs the `computer-use-2025-11-24` beta header, and they differ in click precision.

Claude Sonnet 4.6 is more mechanically precise at clicking than Claude Opus 4.6, and it holds up better when screenshots have to be downscaled heavily. Claude Opus 4.7 narrows that gap: its precision is roughly comparable to Claude Sonnet 4.6. Its higher resolution limit also means your screenshots need less downscaling in the first place.

On click precision alone, that favors Claude Sonnet 4.6 or Claude Opus 4.7 over Claude Opus 4.6.